**Q: We've used toolRunner in our TypeScript app since the week it shipped and never upgraded. I tried handing it an AbortSignal and some custom headers. Were those there from the start?**

No, both were added later. The Anthropic TypeScript SDK introduced its toolRunner helpers in version 0.63.0 on 2025-09-17. Custom header support for toolRunner came in the next release, 0.64.0, on 2025-09-26. Support for AbortSignal, the standard JavaScript cancellation signal, reached the tool runner much later, in version 0.84.0 on 2026-04-07.

If you are still on 0.63.0, you have neither addition. Moving to 0.64.0 gets you custom headers, while 0.84.0 is the first version in which the tool runner had both custom headers and AbortSignal support.